# Troubleshooting: Claude Tag doesn't answer in a Slack channel

**Symptom.** Someone mentions Claude in a channel and gets a notice or silence, or Claude doesn't reply to channel messages when the team expects it to.

**Where to look.** Open `claude.ai/admin-settings/claude-tag` and go to the **Channels** tab under **Claude's access**. Every scope (a channel, a workspace, or the whole organization) has its own page, and the page named **Slack** is the organization-wide one. Most controls there need the Owner role or, on the Enterprise plan, the **Claude Tag Admin** permission.

**Check 1: Is Claude turned on?** The Enable Claude Tag setting switches Claude on or off in a scope. On the **Slack** page the switch has a different name, so look there for **Respond in all channels** or **Respond in channels**.

**Check 2: Which version is the scope on?** The Claude Tag version setting offers **New**, and on a workspace or channel it also offers **Inherit**. A scope may still show **Legacy (disabled)**. That value can't be selected, and where it remains in place, a channel mention produces a notice or no reply instead of an answer. Set the scope to one of the selectable values.

**Check 3: When is Claude meant to reply?** **How Claude participates** governs when Claude replies to a channel's messages. Look for it on the channel itself, because workspaces and the organization don't have it. A channel member can adjust it from Slack or from the channel's Configure page. If the scope's **Channel member edits** setting is **Block**, members can't make that change, and it has to go to someone with admin rights.